**Scoring a whole corpus against one query in two NumPy lines**

Once a Python program has Voyage AI vectors for its documents (`doc_embds`) and for a query (`query_embd`), it needs a relevance score for each document and the position of the winner. Cosine similarity is one such score. Every Voyage AI vector has length 1, so cosine similarity and the dot product give the same number. A single multiplication therefore scores everything, and a second call locates the top result:

```python
import numpy as np

similarities = np.dot(doc_embds, query_embd)
retrieved_id = np.argmax(similarities)
```

`np.dot` produces the scores, and `np.argmax` yields the index of the highest one.